Lucía, an Owner of a publishing company's Claude organization, keeps editing roles one person at a time, although the company directory already sorts staff into groups. She wants those groups to set each person's role, but she cannot find a switch for it.

The option she needs is Enable group mappings. It controls role or seat tier assignment in Claude or Claude Console according to group membership in the Identity Provider (IdP). It works with both automated provisioning modes: Just-in-time (JIT), which adds users at first login, and SCIM directory sync, which is unavailable on Team plans.

The toggle appears inside the User provisioning section once JIT or SCIM is selected, and Lucía's organization is still on Invite only. She selects JIT under Organization settings > Organization and access, toggles on Enable group mappings, and waits to save until all users are assigned to their groups.